Developers who already hand Claude Sonnet 5 a concrete design spec, or ask it to propose directions first, can add a short anti-"AI slop" directive to the system prompt as well, because the `<frontend_aesthetics>` snippet works well alongside both approaches. When a few lines are not enough and a fuller treatment is wanted, the resource to read is `plugins/frontend-design/skills/frontend-design/SKILL.md` in the anthropics/claude-code GitHub repository, known as the frontend-design skill.